**Q: I switched memory off in Claude and my recaps vanished from the Reflect page. I assume they're gone from my data export as well?**

That assumption is wrong. Turning memory off (the **Generate memory from chats** setting) hides your stored monthly recaps in Claude, but it doesn't delete them. A Claude data export includes saved recaps even when the Reflect page doesn't show them, and memory being off is one of those cases. If you want them removed, use "Delete stored reflections" on the Reflect page, which works with memory on or off and can't be undone. Deleted recaps aren't exported, although in some cases a recap can stay stored for longer. The recap feature is for Free, Pro, Max, and Ultra plans.